To see both the original request for a change and the decisions made about it, a team needs the two documents stored together. Claude Academy's AI-native SDLC playbook arranges this by having the Claude-written requirements and design spec committed next to the intent file it came from. The resulting file pair is intent.md, covering the ask, and spec.md, covering the decisions.